**Q: I'm about to reset the MSIX package of Claude Desktop on third-party (3P) on a Windows machine. Will that wipe the user's data, or is it safe?**

It depends on where the data is. With the MSIX installer, a user's data can also be in two folders under `%LOCALAPPDATA%\Packages\Claude_pzs8sxrjxfjjc\LocalCache\`:

- `Local\Claude-3p\`
- `Roaming\Claude-3p\`, which can still hold data from versions earlier than 1.5186.0

An uninstall or a reset of the MSIX package can delete the data in these folders, so back it up first.

Data at `%LOCALAPPDATA%\Claude-3p\` behaves the opposite way. It stays on the device after an uninstall or a reset, sign-ins included, so neither action clears it.